**Admin API key objects: old field out, `scope` in**

The API key object returned by the Claude Admin API changes shape in API version `2026-10-21`. List, retrieve and update responses omit `workspace_id` and carry `scope`, an object describing what the key is scoped to. A plain rename in code is not enough, because `scope` holds different values than the old field did. One use of the old name remains: the endpoint that lists API keys still accepts `workspace_id` as a filter.